An analytics engineer, Lucía, works at a retailer that reaches Claude through Google Cloud (Anthropic managed). Her nightly job starts Managed Agents sessions, and she wants a final step that files each one away using the Google credentials already on the machine.

The Managed Agents beta endpoint Archive Session covers this. On Google Cloud, the URL contains the project, the `global` location and the workspace ID, followed by `invoke` and the usual session path:

```bash
curl https://claude.googleapis.com/v1/projects/$ANTHROPIC_GOOGLE_CLOUD_PROJECT/locations/global/workspaces/$ANTHROPIC_GOOGLE_CLOUD_WORKSPACE_ID/invoke/v1/sessions/$SESSION_ID/archive \
    -X POST \
    -H 'Content-Length: 0' \
    -H 'anthropic-version: 2026-10-21' \
    -H 'anthropic-beta: managed-agents-2026-04-01' \
    -H "Authorization: Bearer $(gcloud auth application-default print-access-token)"
```

The bearer token comes from `gcloud auth application-default print-access-token`, which the shell runs inline. The `Content-Length: 0` header accompanies the empty body. Lucía fills in three variables: the project, the workspace ID and the session ID.